The manager of a core imaging facility wants his staff to learn to work with AI and has to tell the department head two things: how much time the training will take, and whether people will come away with a credential to list in their annual review.

For AI Fluency for Scientists, a Claude Academy course in beta, both answers are short. The course contains 40 lessons and takes about 3 hours in total, so that is the figure he should put in his request for staff time. It awards no completion badge. If the department head expects a badge as proof that each person finished, the manager should say up front that this course does not issue one.